The only engineer at a furniture store would rather have the shopping assistant hosted for her than run its loop on her own machines, and she wants to avoid deploying anything by accident.

Anthropic's commerce-agents repository offers Managed Agents as one of its three ways to run an agent. On this path a hosted agent works over the same skills and contracts as on the Messages API and Agent SDK paths, and it calls her MCP server. One script handles it, given the agent's directory:

```bash
scripts/deploy_managed_agent.sh shopping-agent/managed-agents/shopping-agent
```

For the back-office agent she passes the equivalent `merchant-agent/...` path instead. The `--live` flag is what deploys, so she adds it only when she means to put the agent up.